# Code review: authorization discovery in an MCP client

The outline below was submitted for an MCP client that targets the Model Context Protocol specification, version 2026-07-28. It covers what happens once the client has the MCP server's protected resource metadata, the document that names the authorization server (here `https://auth.example.com`).

```text
1. read the authorization server URL from the resource metadata
2. GET https://auth.example.com/.well-known/openid-configuration
3. run the OAuth 2.1 authorization flow
4. send the token request to the MCP server
```

**Step 1 skips validation.** In the specification's example flow, the client validates the resource server metadata and builds the authorization server metadata URL first. Only then does it contact the authorization server.

**Step 2 tries a single endpoint.** Clients must attempt both OAuth 2.0 Authorization Server Metadata and OpenID Connect discovery endpoints, in priority order. For an issuer URL without a path component, `oauth-authorization-server` comes first. Issuer URLs with a path follow a different list of three endpoints. The returned document's `issuer` must also be identical to the issuer identifier used to construct the URL.

**Step 3 is placed correctly.** The OAuth 2.1 flow runs between the client and the authorization server after the authorization server metadata has been retrieved.

**Step 4 has the wrong recipient.** The MCP server is the resource server. The token request belongs with the authorization server, which answers with the access token.

Revised outline:

```text
1. validate the resource metadata, build the authorization server metadata URL
2. try in order:
   GET https://auth.example.com/.well-known/oauth-authorization-server
   GET https://auth.example.com/.well-known/openid-configuration
3. reject the metadata if its issuer differs from https://auth.example.com
4. run the OAuth 2.1 authorization flow
5. send the token request to the authorization server
```